Use cosign, version 3 or later, to check the signatures on an MCP tunnel release for Claude Enterprise. Anthropic's release workflow signs three artifacts: the Helm chart, the `tunnel-gateway` image (the proxy), and the `tunnel-client` image. Helm, Argo CD, and Docker don't check those signatures. Run the check yourself before each install and before each upgrade.